Priya has just taken over as administrator of her company's Claude Enterprise organization. Before she proposes new labels for projects, she wants to see which label names her predecessor set up, with the most recent additions at the top.

The List Project Tag Keys endpoint of the Claude Admin API answers this. A tag key is a name that appears in a project's `tags`. The call is:

```
GET /v1/organizations/apps/project_tag_keys
```

It returns the organization's tag keys newest first, so the latest additions lead the list and Priya has no sorting to do. The Admin API for project tags is in beta for eligible Claude Enterprise organizations. Her request needs an organization-level Admin API key with the `read:project_tags` scope, and it must carry the header `anthropic-beta: ce-project-tags-2026-10-09`.